**Enterprise team lead: We have a Java service and a .NET service. What dependencies does each need for Claude Models on Google Cloud (Anthropic managed)?**

Java takes two artifacts, `com.anthropic:anthropic-java` and `com.anthropic:anthropic-java-google-cloud`, and both must be at the same latest version. You plug `GoogleCloudBackend`, from the package `com.anthropic.googlecloud.backends`, into the client builder:

```java
AnthropicOkHttpClient.builder().backend(GoogleCloudBackend.fromEnv()).build()
```

C# takes a single package and has a dedicated client class:

```bash
dotnet add package Anthropic.GoogleCloud
```

```csharp
using Anthropic.GoogleCloud;

var client = new AnthropicGoogleCloudClient();
```

The designs differ, then: Java configures a backend on `AnthropicOkHttpClient`, while C# constructs `AnthropicGoogleCloudClient` directly. Both clients are in beta.